Custom network configuration in Claude Code on the web (now called cloud sessions) lets a user choose which domains Claude Code can connect to from its sandbox, the isolated environment in which each task runs. Anthropic's example is allowing Claude to download npm packages over the internet, so that it can run tests and validate changes.